**How the server records a call that it closes**

To close an open tool call, the server writes an error result for it. This applies to Claude Managed Agents (beta header `managed-agents-2026-04-01`) in sessions with async tools. The error flag has the value `true` and is spelled `IsError` in C# and Go, `isError` in Java and PHP, and `is_error` otherwise. Which event holds the flag follows from the kind of tool:

- A built-in tool call gets `agent.tool_result`.
- An MCP tool call gets `agent.mcp_tool_result`.
- A call to a custom tool of the agent gets `user.custom_tool_result`.